**Case comparison: two internal Git hosts, two different setups**

An operator of self-hosted Claude Managed Agents has to connect two Git hosts. Both hostnames resolve to private addresses, yet they are configured differently, and the deciding question is who controls the DNS records.

**Host A: `code.example.com`, records controlled by the operator.** The hostname goes under `git.allowed_hostnames` and a second time under `git.private_hostnames`, where it is written without a port.

**Host B: `10.20.0.15`, records controlled by another party.** Here the hostname is set aside. The IP address goes under `git.allowed_hostnames`, and repository URLs given to sessions use the IP address as well.

```yaml
git:
  allowed_hostnames:
    - code.example.com
    - 10.20.0.15
  private_hostnames:
    - code.example.com
```

Three requirements are the same for both hosts.

First, each must be listed. Sessions can use only the hosts under `git.allowed_hostnames`, and a public host such as `github.com` would need its own entry too. The edit to the settings file has to be applied afterward.

Second, certificates matter separately from addressing. If either host uses a private certificate authority, trusting that authority is part of the setup and comes before the change is applied.

Third, the network path must exist. The Managed Agents server connects to the Git host directly, and Git traffic ignores `HTTPS_PROXY`, so a working proxy doesn't help: the network itself has to allow the server to reach each host. The server is in this path because it relays the sandbox's Git traffic and adds the access token along the way, so the token never enters the sandbox.